**I assumed turning effort down to `low` would be a bad idea for anything in production. Is it really reasonable for labeling support tickets?**

For simple, high-volume requests, yes. Claude Haiku 5.5 (`claude-haiku-5-5`) at `low` effort handles that kind of work, and classification is a typical case. Effort is set per request through `output_config`. Anthropic's ticket routing example does it this way with the Python SDK:

```python
message = client.messages.create(
    model="claude-haiku-5-5",
    max_tokens=2048,
    output_config={"effort": "low"},
    messages=[{"role": "user", "content": classification_prompt}],
)
```

In this snippet, `client` is `anthropic.Anthropic()` and `classification_prompt` holds the instructions plus the ticket text. The recommendation covers simple requests. A classification problem that calls for deep subject matter expertise, many intent categories, or complex reasoning may warrant the larger Sonnet model.